**Questions and answers on Anthropic's July 2024 Console prompt tools**

*What did Anthropic announce, and when?*
The announcement, dated July 9, 2024, said that prompts could now be generated, tested and evaluated directly in the Anthropic Console. Automatic test case generation and side-by-side output comparison were among the new features.

*What problem was the release meant to address?*
Anthropic said that results from AI-powered applications depend significantly on prompt quality, and that crafting a high-quality prompt is challenging. It named two requirements: deep knowledge of the application's needs, and expertise with large language models. It said it had streamlined the process in order to speed up development and improve outcomes.

*How can a team tell whether an edit to a prompt was an improvement?*
The Console supports human grading. Subject matter experts, meaning people who know the application's field, can rate the quality of responses on a 5-point scale. A developer uses those ratings to see whether changes to the prompt have made the responses better.

*Who could use the new features?*
Anthropic stated in the July 9, 2024 announcement that test case generation and output comparison were open to all users on the Anthropic Console.